**Q: Our agent runs for dozens of turns. Do we pay full price for the Claude advisor tool's definition on every single one?**

Not if you use prompt caching. The advisor tool, a beta feature that lets the model running the loop consult a stronger model, has a definition of about 1,000 prompt tokens per request. In a multi-turn agent loop with prompt caching, that definition is billed at the cache-read price after the first request. The cache-read price differs by model, so check the rate for the one you run.

The overhead weighs most on short, single-request tasks, which have no later turns to read the definition from the cache. It applies whether or not the advisor is ever consulted.